A product manager at a small software company keeps watching her team correct the same AI assistant for the same mistakes, week after week. She wants a worked example from a real company that got its automated helpers to learn from those corrections.

One is "How Warp builds self-improving agents on Claude," written by Michael Segner and published on claude.com on August 26, 2026, in a series on how startups are transforming their industries with AI. Warp is an AI-powered terminal and agentic development environment that builds on the Claude Platform. The article describes how Warp turned stateless user feedback, which normally vanishes when an agent's session ends, into a self-improvement loop for its agents. The mechanism is a framework based on Agent Skills, which are files that encode knowledge for an agent outside its raw prompt.